**Why a messages-only gateway is not enough for every commerce-agents path**

A gateway limited to `/v1/messages` leaves one of the three runtime paths in Anthropic's commerce-agents repository unserved. That path needs multipart requests to `/v1/skills` forwarded, along with `/v1/agents`, and its host application relies on `/v1/environments`, `/v1/sessions` and the stream of session events. The proxy must also leave the `anthropic-beta` headers unchanged. The path with these requirements is Managed Agents.